The Code with Claude session "Claude and Sol the Trophy Tomato" names three components of the system that let Claude keep a tomato plant alive for 100 days. The first was a sensor-to-actuator loop, a cycle that runs from sensor readings to devices that take physical action. The second was self-compacting context, which sustained a months-long conversation. The third was a guardian daemon (a daemon is a background process), which provided fail-safe recovery.